**Questions and answers about unified Claude and Anthropic's webinar for admins**

*What does Anthropic mean by "unified Claude"?*
The term refers to the merging of Chat and Cowork. Anthropic describes the result as a single place for the whole range of tasks, starting with a quick question and extending to a deliverable produced with a full analysis.

*Where does Anthropic explain the change to organizations?*
Anthropic offers an on-demand webinar titled "Unified Claude: What it means for admins." It is meant for admins and security teams, and it addresses three practical matters: what is changing for their organization, when it changes, and how to make the switch.

*What benefits does Anthropic claim?*
Anthropic's position in the webinar is that one unified Claude is easier for admins to govern and simpler for their teams. The company also says that it makes using Claude for work easier for end users.

*Does the webinar address security?*
Yes. One of its listed topics is how to run a security review for the unified Claude experience.

*What does it cover on governance?*
The webinar explains how unified Claude simplifies the governance experience for admins.

*Is there anything on timing and preparation?*
The rollout timeline is one of the webinar's topics, and it is paired with what admins can do now to prepare.